**I assume the Google Slides plugin for Claude only handles text. No charts, tables or images, right?**

That assumption is mistaken. Through the Google Slides plugin in the Claude marketplace, Claude can insert tables, images and charts from Google Sheets. It does cover text as well: Claude can write new text and restyle existing text. At the level of the whole deck, Claude can summarize a presentation, add slides and change their order. It can also bring in slides from another presentation, so material that already exists in one deck can be pulled into the one you are working on.